**Q: I spotted something called Lattice while browsing plugins on the Claude marketplace. What is it?**

Lattice is a plugin listed on the Claude marketplace under the tagline "Lattice, wherever you work." The listing calls the connection it provides Lattice MCP, and describes its job as bringing performance-management context into Claude. The context in question is the material that builds up around how people perform at work: meetings, feedback, goals and updates. Lattice's pitch is that this material becomes available inside a Claude conversation. The listing page carries an "Add to Claude" button and names the tools that come with the plugin, such as `find-feedback` and `list-goals-for-employees`.